**Cancelling or archiving a dream in Go**

Deleting or updating a dream is not something anthropic-sdk-go offers, because its beta Dreams service consists of New, Get, List, Archive and Cancel. The two actions that can be posted to an existing dream use the paths /v1/dreams/{dream_id}/cancel and /v1/dreams/{dream_id}/archive, and both give back the dream as `*anthropic.BetaDream`. The matching Go methods are `client.Beta.Dreams.Cancel` and `client.Beta.Dreams.Archive`.

```go
client.Beta.Dreams.Cancel(ctx context.Context, dreamID string, body anthropic.BetaDreamCancelParams) (*anthropic.BetaDream, error)
client.Beta.Dreams.Archive(ctx context.Context, dreamID string, body anthropic.BetaDreamArchiveParams) (*anthropic.BetaDream, error)
```